**There are Parquet files showing up in our EFS bucket every day that we never wrote. Should I be worried?**

If they sit under `inventory/` or `safeguards-data/inventory/`, they're expected. A Claude Platform Enterprise Frontier Safeguards (EFS) S3 bucket inventories itself daily in Parquet, covering all object versions. `anthropic-slab` and `anthropic-media` deliver to the prefix `inventory`, while `anthropic-safeguards-slab` and `anthropic-safeguards-media` deliver to `safeguards-data/inventory`.

S3 itself does the writing. The policy statement `S3DeliversInventoryReports` grants `s3.amazonaws.com` `s3:PutObject` on those two folders, provided `aws:SourceAccount` is the bucket's account, `aws:SourceArn` is the bucket's ARN, and `s3:x-amz-acl` is `bucket-owner-full-control`.